**I'm on Pro and tired of confirming every calendar invite Claude handles through Microsoft 365. Can I turn the prompts off myself?**

Yes, tool by tool. On Free, Pro, Max, and Ultra plans, outside "Automatically approve" mode, Claude asks by default before using the Microsoft 365 connector tools that need confirmation: sending or forwarding email, sending Teams messages, creating, changing, deleting, or responding to calendar events, and setting an automatic reply. Each user can choose Always allow for any of these tools, and from then on Claude uses that tool without asking. For invitations, the tool is `outlook_respond_to_event`, which accepts, declines, or tentatively accepts them. Tools you leave alone keep prompting by default.